**A note to a new cloud admin: which link decisions you can take back**

Hi Marek,

You're taking over our AWS accounts, and one of them is a linked cloud account: we linked it to our Anthropic organization in the Verification Portal. Before you tidy up roles, here is what you can reverse alone and what needs Anthropic.

You'll find a role called `AnthropicVerification`. It is the verification access that we granted during linking, and its only permission is to read its own definition. You're free to remove it at any time. Open the account's page in the portal and follow the instructions under **How to revoke**.

Removing the role leaves the account linked. It does have a cost: for an AWS account, and likewise for a Google Cloud project, we can't refresh the linked account while the access is gone. Granting the access again restores that, so this change is one you can undo yourself.

Two other changes are out of our hands. If we ever want the account unlinked, or moved under another Anthropic organization, the request goes to our Anthropic account team or to Anthropic support. Revoking access accomplishes neither.

The second concerns the question about what an account is used for, which the portal can ask when you link our next AWS account. Picking between **Internal use** and **Customer use** deserves a conversation first. Some access levels work only with **Internal use**, and only Anthropic support can help us change the answer afterward.

Lena